A freelance game developer named Tomasz designs levels with Claude, writes code in Cursor and brainstorms dialogue in Gemini. Each tool knows only its own part of the project, and he wants all of them working from the same background.

The Jetpost plugin in the Claude marketplace is meant for this situation. According to its listing, Jetpost keeps memory and context in sync across Claude, ChatGPT, Grok, OpenClaw, Hermes, Muse, Devin, Gemini, Cursor and the other AI tools a person uses. All three of Tomasz's tools appear on that list by name. The listing explains that decisions, plans and research live in one place that any AI assistant can read. One of its example prompts shows the wording for saving context from Claude for another tool: "Save what we decided today so I can pick it up in ChatGPT."